`session.thread_status_idle` says that a thread in a Claude Managed Agents (beta) session finished its turn and is awaiting input, and it includes a `stop_reason`. `session.thread_status_rescheduled` says a thread hit a transient error and is retrying automatically. `session.thread_status_running` says a thread began executing, and every session emits it for its primary thread. Multiagent sessions additionally cross-post child-thread transitions to the primary stream.